A freelance consultant is about to tell a property management client how much work it will take to absorb the maintenance helper into the main agent. He plans to test later whether the written instructions matter, and he does not want that cost to arrive as a surprise. Anthropic's single-agent-loop-kit addresses this in its fold step, where a subagent becomes a skill plus tools. The with-and-without-skill check reruns the domain's tasks with the skill removed and the tools left in. Because it is a paid run, the kit says to include it when first stating how big the fold is. The check should also need no code change, so the kit says to use a switch that hides the skill. The file `templates/skill_loader.py`, which shows how to load skills on demand in about forty lines, has such a switch.